**How do I check that Claude can actually call the tool I registered in my MCP App's view?**

Test it in Claude on the web. An app tool is one that your view's script registers so that Claude can change what's on screen. The steps are:

1. Add your server to Claude as a custom connector.
2. Open a new conversation with the unified Claude experience, which combines chat and Cowork.
3. In the message box, set the permission setting to **Manual**.
4. Ask Claude to open the app, naming your connector.
5. Send a second message requesting a change.

For a shopping list view with an `add_item` tool titled **Add item**, ask for milk. Claude requests approval for **Add item**, and milk shows up once you allow it. App tools aren't available in every organization or conversation.